A logistics startup's agent queries a vendor service that returns bulky records the team cannot change. The lead developer worries that the last request to Claude, the one that produces the answer, will be swollen with all that data.

Programmatic Tool Calling (PTC) on the Claude API addresses this: Claude writes code that calls the tools in the Code Execution environment and removes irrelevant material before it reaches the model's context window. The Claude Cookbook's Python tutorial of November 24, 2025 tested it with `claude-sonnet-4-6` on a mock expense API whose `get_expenses` function can return several hundred records per employee, each with receipt URLs, approval chains and merchant details. Despite that volume, the final API response used 5,611 input tokens and 205 output tokens, 5,816 in total. Those counts describe that one response in that example, not the whole run.